**Q: One of our teams uses Microsoft Foundry hosted on Anthropic and another uses Google Cloud. Do we need separate model lists for task budgets?**

One list covers both teams. Microsoft Foundry (hosted on Anthropic) and Claude Models on Google Cloud, whether Anthropic managed or Google managed, support task budgets on the same 14 models: Claude Fable 5.2, Claude Fable 5.1, Claude Fable 5, Claude Mythos 5.2, Claude Mythos 5.1, Claude Mythos 5, Claude Opus 5.6, Claude Opus 5.5, Claude Opus 5, Claude Opus 4.8, Claude Opus 4.7, Claude Sonnet 5.6, Claude Sonnet 5.5 and Claude Haiku 5.5.

A task budget is an advisory token allowance for an agentic loop, offered in beta through the Messages API with the `task-budgets-2026-03-13` header. Microsoft Foundry hosted on Azure has a different, shorter list.